# Troubleshooting: a tool fails inside the Claude Code sandbox on macOS

Claude Code's sandbox cuts Bash commands off from parts of your filesystem and network. When a tool breaks under it on a Mac, match the symptom to a key below. Every key on this page can go in any settings file: `~/.claude/settings.json`, `.claude/settings.json`, `.claude/settings.local.json` or your organization's managed settings.

**A dev server can't listen on a port, or a test can't connect to localhost.** `sandbox.network.allowLocalBinding` lets sandboxed commands on macOS do both.

**Playwright or the iOS Simulator can't reach its XPC services.** Use `sandbox.network.allowMachLookup`, which gives sandboxed macOS tools like these access to those services.

**A command needs a Unix socket.** List the socket's path in `sandbox.network.allowUnixSockets`, which applies on macOS. The wider alternative is `sandbox.network.allowAllUnixSockets`, which lets sandboxed commands connect to every Unix socket.

**`gh`, `gcloud` or `terraform` can't verify TLS behind a MITM (man-in-the-middle) proxy.** `sandbox.enableWeakerNetworkIsolation` lets these three tools verify TLS in that situation inside the macOS sandbox.

**The command still needs to run unsandboxed.** Name it in `sandbox.excludedCommands`, the list of commands that Claude Code can run outside the sandbox.

**Claude Code refuses to start.** Check your settings files for `sandbox.failIfUnavailable`. That key makes Claude Code refuse to start when the sandbox fails its startup check. An Anthropic-hosted environment is the exception, and the refusal does not apply there.